Within a `web_fetch` tool definition, the entry `"allowed_callers": ["direct"]` disables dynamic filtering. Web fetch is Claude's tool for retrieving webpages and PDF documents, and dynamic filtering lets Claude write and run code that trims fetched content before it enters the context window. Because of that filtering, `web_fetch_20260209` and every later version are ineligible by default for Legacy ZDR and EFS ZDR, two zero data retention (ZDR) arrangements. Restrictions for Covered Models apply to web fetch's ZDR eligibility in general.

```json
{
  "type": "web_fetch_20260209",
  "name": "web_fetch",
  "allowed_callers": ["direct"]
}
```